**I assumed the datasets I attach in Claude Science stay on my laptop. Is that right, and can my colleagues see them?**

That assumption is mistaken. Files that you attach in Claude Science are stored on Anthropic's servers with your chat, and so are the figures, tables, and other files that Claude makes for you. Anthropic encrypts these files both in transit and at rest.

Other members don't get your files unless you share them. One point applies on Team and Enterprise plans: the files are kept in your organization's account, and the organization may be able to access them through data exports.